**"hooks module left out" versus "refused" in Claude Code test errors**

"hooks module left out" is the wording Claude Code v2.1.326 or later uses in the error thrown when a policy mod stops another mod during `claude plugin test`. Earlier versions say "refused" instead. A policy mod is one an organization lists in `prependPlugins`. When the example `acme-guard` stops an inline mod called `runner` on a recent version, the message begins `runner: hooks module left out by acme-guard`. A TypeScript test can accept either wording with one regex:

```typescript
expect(message).toMatch(/^runner: (hooks module left out|refused) by acme-guard/)
```